**Reference card: the seven `AccountTelemetryDestination` actions**

Seven IAM actions in the `aws-external-anthropic` namespace carry `AccountTelemetryDestination` in their names. On Claude Platform on AWS, each one authorizes a single route that starts with `/v1/organizations/telemetry_destinations`. On the bare collection path, the Create action covers `POST` and the plural List action covers `GET`. The other five work on one destination, identified by `{id}`.

```text
CreateAccountTelemetryDestination          POST   (collection)
ListAccountTelemetryDestinations           GET    (collection)
GetAccountTelemetryDestination             GET    /{id}
UpdateAccountTelemetryDestination          POST   /{id}
DeleteAccountTelemetryDestination          DELETE /{id}
TestAccountTelemetryDestination            POST   /{id}/test
ListAccountTelemetryDestinationWorkspaces  GET    /{id}/workspaces
```